**Code review: porting the search harness to a new benchmark**

A teammate adapted the Claude Cookbook's agentic search harness (Messages API, Python SDK) to a set of single-answer research questions. `sample()` is the harness function that runs the search agent on one problem.

```python
rows = []
for q in questions:
    r = sample(q["problem"])
    g = grade_response(client, GRADER_MODEL, q, r["text"])
    rows.append({"id": q["example_id"], "f1": g["f1"]})
```

**Approved: the loop is untouched.** A port to another deep-research benchmark consists of `[{problem, answer, answer_type}]` rows, a few config lines and a grader function. The agent loop stays the same.

**Change requested: the grader.** `grade_response` computes F1, which suits set-valued answers such as DeepSearchQA's. These questions have one answer each, like BrowseComp's. For BrowseComp the Cookbook replaces only the grader and keeps the tools, betas and `sample()` as they were. Its judge returns A (correct), B (incorrect) or C (abstain), and accuracy is the share of "A" verdicts.

**Change requested: record more per question.** The Cookbook's DeepSearchQA evaluation stores `tool_calls`, input tokens, output tokens, `g["f1"]` and the extracted answer in a pandas DataFrame and then averages F1. Keep those columns and replace the score.

```python
import pandas as pd
from utils.agentic_search import grade_browsecomp

rows = []
for q in questions:
    r = sample(q["problem"])
    g = grade_browsecomp(client, GRADER_MODEL, q, r["text"])
    rows.append(
        {
            "id": g["example_id"],
            "tool_calls": r["tool_calls"],
            "in_tokens": r["usage"]["input_tokens"],
            "out_tokens": r["usage"]["output_tokens"],
            "letter": g["grader_letter"],
            "accuracy": g["accuracy"],
            "answer": g["extracted_answer"][:60],
        }
    )
df = pd.DataFrame(rows)
```

Hold `GRADER_MODEL = "claude-opus-4-6"` fixed so that scores stay comparable across the models being tested.